Three Claude plans, Pro, Max, and Ultra, and one country, the US, were named for a beta rollout that Anthropic announced on November 5, 2026. The rollout was to begin during the week of the announcement. The feature concerned was Personal Finance in Claude, the read-only tool for asking questions about connected bank and card accounts.